# Four Misconceptions About Claude Compliance API Directory Data

**"An Admin API key has the broadest access, so it will work."** It will not. The Compliance API's organization, user, role, group, and settings endpoints answer an Admin API key (`sk-ant-admin01-...`) with 403 Forbidden. They accept one key type, the Compliance Access Key (`sk-ant-api01-...`). It is created in claude.ai, or at admin.claude.com if the parent organization is enrolled in Centralized Management.

**"`organization_role` describes all of a user's roles."** That field, found on records from List organization users, holds only the built-in membership level inside the organization being listed. It takes one of nine values: `admin`, `billing`, `claude_code_user`, `developer`, `managed`, `membership_admin`, `owner`, `primary_owner`, or `user`. Custom role-based access control (RBAC) assignments form an independent axis, and List roles returns them.

**"Once someone is removed, their history is gone."** Removal drops the person from List organization users at once, since that endpoint shows active members only. The Activity Feed still holds what they did for the full retention window, indexed under the same `user_...` ID.

**"`organization_id` always starts with `org_`."** The prefix appears on Activity Feed, chat, and project records. The effective-settings endpoint, which returns the data-privacy, security, and capability settings actually in force for one organization, is different. In its response `organization_id` is a bare UUID, identical to the `uuid` that List organizations reports for that organization. A parser that insists on the prefix will reject valid settings responses.